The finance team at a farm-equipment rental startup prefers software spending to run through Google Cloud, where the company's backend already lives. A developer wants to add Claude to the booking assistant and would like to use the Claude API that Anthropic itself operates.

Claude Models on Google Cloud (Anthropic managed), launched on October 22, 2026, meets both wishes. It is the Claude API operated by Anthropic and reached through the company's own Google Cloud project. The responsibilities divide this way:

- **Operation of the API:** Anthropic.
- **Access control:** Google Cloud IAM.
- **Billing:** Google Cloud Marketplace.

The developer therefore arranges the booking assistant's access in Google Cloud IAM, and finance sees the charges through Google Cloud Marketplace. The full name matters when choosing, because a separate offering is called Claude Models on Google Cloud (Google managed).